The catering company's menu changed at noon, and a bulk job submitted that morning is still writing dish descriptions from the old list. The Java developer's first instinct is to kill the process that polls it, yet what he wants is to tell Claude Platform to stop the job itself.

The job is a Message Batch, a set of Messages API requests that Claude processes asynchronously. The Claude Java SDK stops one through `cancel`, which takes the batch ID and returns a `MessageBatch`:

```java
MessageBatch canceled = client.messages().batches().cancel(batch.id());
System.out.println(canceled.processingStatus()); // canceling
```

The status on the returned object reads `canceling`. If he adds a check on it, `processingStatus()` returns a class and is not a Java enum, so comparisons use `equals`. When results are read, `response.result().canceled()` identifies the requests that were canceled.